The hiring-screener skill, part of Anthropic's small-business plugin, treats two kinds of prestige as off-limits when Claude screens applicants. School name or prestige is excluded as a proxy for class and money and as a weak predictor of trade performance. Employer prestige or brand name is excluded because the score goes to the work described rather than the logo it was done under: "A big name buys no points and a small shop loses none."